**Two tool checks that every Claude Opus 5.6 migration shares**

The no-text check and the tool loop check both appear in the Claude Opus 5.6 migration checklist without a restriction on the starting model. The first applies when the model answers through a tool: your Messages API code has to handle a response that contains no text. The second applies when an application uses server tools and client tools together: review its tool loop. Each check depends on how the application uses tools, not on which Claude model it ran on earlier.